An events company has an agent plan venue research for a dozen cities in one session, launching a separate background job per city. The eleventh launch fails, although several earlier jobs are doing nothing. Each job is a workflow run in Claude Managed Agents (beta), the execution of a program the agent wrote to run many agents.

By default a session can have 10 runs open at once, and idle runs count toward that number. At the limit the server refuses to start another run. The agent's tool call gets an error, and the client gets a `workflow_run.error` whose `error.type` is `max_workflow_runs_error`. The cap applies only to open runs; over its life a session can start any number. The developer can wait for a run to end, or send a `user.message` asking the agent to stop its runs.